Launch is days away, and Jonas, a program manager, gets asked in Slack whether Europe is in scope. The launch plan is long, he has no time to re-read it, and a bare "yes" from anyone would not settle the matter.

Claude Tag, which handles `@Claude` messages in Slack, can check a named document for him. He points it at both the document and the question:

```text
@Claude does the launch plan cover the EU rollout? Quote the relevant section if it's there.
```

The phrase "Quote the relevant section" turns a yes/no reply into evidence that Jonas can read in the thread. If the plan lives in Google Drive, Notion or Confluence, the channel must have that "Knowledge and docs" connection for Claude to search it, and an admin can add a missing one.